**`CLAUDE_CODE_SHOW_HIDDEN_CHARACTERS`**

`CLAUDE_CODE_SHOW_HIDDEN_CHARACTERS` switches off the way Claude Code 2.1.353 (December 18, 2026) began displaying invisible characters. That version showed them as `U+` codes, except on third-party providers, and text copied from Claude Code included the codes. To stop this, give the variable the value `0`:

```
CLAUDE_CODE_SHOW_HIDDEN_CHARACTERS=0
```